**Model retirement in Claude Managed Agents: what the developer moves**

Model retirement does not trigger any upgrade in Claude Managed Agents (beta). Each agent stays on the model it was given until you change it. Before the retirement date shown on the Model deprecations page, check five kinds of usage: an agent's own model, an agent's advisor model (the second model it consults), agents that another agent lists, existing sessions, and scheduled deployments. Agents get updated, deployments get moved to the new agent version, and existing sessions get replaced with new ones.